**I assumed the Merchkit plugin for Claude only edits one product at a time. We have a lot of half-finished listings, so is that going to be a slog?**

That assumption is mistaken. The Merchkit plugin can create and update products and attribute values either one at a time or in bulk, which its Claude marketplace listing calls enriching at scale. Merchkit's listing also says you can let Claude fill the gaps that make products invisible to shoppers and AI agents, so your half-finished listings are the sort of work it describes. According to the same listing, each write tool previews the exact change before it applies, and nothing is written until you confirm.